Rendering a code execution turn from the Claude API means sorting a mixed sequence of blocks, since prose and tool activity are interleaved in the response. Take a turn in which Claude creates a file in the sandboxed container and describes the work. The description comes as `text`. The action that Claude is taking comes as `server_tool_use`. The outcome of the file operation comes as `text_editor_code_execution_tool_result`.